Abdul runs technology for an advisory practice and is reading through a plugin's instructions before showing it to his advisors. He wants to know how much about a client ends up in a brief on their private investments.

In the alts-brief skill of Claude for Financial Advisors, Anthropic's plugin for Claude Cowork, the rule reads: "Treat client data as confidential; only include what's needed for this review". It applies to the markdown file that Claude writes. Because that file carries client data, the skill says it holds what this review needs and nothing more. The review's needs are spelled out: an Executive Summary, a Sources line, the position table, the flags, and questions for the advisor. Abdul also finds that the plugin itself holds no client data; when an advisor runs a skill, Claude pulls what it needs from the connected third-party systems.